Starting from a blank file, a developer at a coworking-space booking site has to decide what a Claude-generated reply to the web client should contain. She wants a starting layout with room for an outcome, a payload, problems and a tracking ID.

Structured outputs on Claude Platform make Claude's response follow a JSON schema, and one example schema for an API-ready body covers these needs with four top-level fields. In Python with Pydantic:

```python
from pydantic import BaseModel


class Payload(BaseModel):
    message: str


class APIError(BaseModel):
    code: str
    detail: str


class Metadata(BaseModel):
    request_id: str


class APIResponse(BaseModel):
    status: str
    data: Payload
    errors: list[APIError] | None = None
    metadata: Metadata
```

`status` is a string. `data` nests a `Payload` that holds `message`, and `metadata` nests a `Metadata` that holds `request_id`. `errors` is a list of error objects and is optional. She passes `output_format=APIResponse` to `client.messages.parse` with a supported model such as `claude-opus-5-6`.